Claude for Financial Advisors is presented by Anthropic with three controls that it says regulated firms need. The first is advisor approval on every action, the second is audit trails, and the third is no training on the firm's clients' data. Anthropic lists these controls among the topics of its on-demand webinar "Inside Claude for Financial Advisors."